Two people at a wedding-planning startup run the same `ant` CLI command against Claude on Amazon Bedrock, with the same region. One wants to know which AWS identity the call uses, and why a teammate's terminal seems to authenticate differently.

When the latest `ant` sends a request to the `bedrock-runtime` endpoint, it signs that request with credentials found through the default AWS credential chain. There is one exception: this doesn't apply when the environment variable `AWS_BEARER_TOKEN_BEDROCK` is set. A leftover value in one shell is the first thing to look for. Clearing it brings back signing from the chain:

```bash
unset AWS_BEARER_TOKEN_BEDROCK
aws sts get-caller-identity
ANTHROPIC_BEDROCK_REGION=us-west-2 ant messages create \
  --model global.anthropic.claude-opus-5-5 \
  --max-tokens 1024 \
  --message '{role: user, content: "Draft a seating-plan email"}'
```

The middle command verifies that the configured AWS credentials work.